The QA part of the AI Tool Handoff Summary, defined by the `ai-tool-handoff` skill in the corporate-legal plugin of Anthropic's claude-for-legal repository, reports how output from Luminance or Kira was checked. It gives the trust level from the plugin's CLAUDE.md practice profile, the number of documents spot-checked, and the error rate with one of three outcomes.

```markdown
### QA

**Trust level:** [per `~/.claude/plugins/config/claude-for-legal/corporate-legal/CLAUDE.md`]
**Sample size:** [N] docs spot-checked
**Error rate:** [X]% — [Accepted / Widened sample / Full re-review triggered]
```